No evaluation question for an MCP server should lean on another: it cannot need a different question's answer, and it cannot presume that some earlier question wrote data. Reaching the correct answer also should not involve modifying state, whether the question instructs the change or merely requires it, since only non-destructive and idempotent tool use is allowed. Both rules appear among the core requirements of the MCP Server Evaluation Guide, which is part of Anthropic's mcp-builder skill in the anthropics/skills repository.